**Curious which memories a Claude Managed Agents dream actually opens and rewrites. Can I follow along live, and can I still read that history tomorrow?**

Yes to both. A dream (research preview) rebuilds a memory store from an input store and past transcripts, and its pipeline runs inside a session of its own. Once the dream is `running`, its `session_id` field identifies that session. Stream the session's events and you see what the dream reads and writes in real time.

The field name depends on the SDK: `sessionId` in Java, `sessionID` in PHP, and `SessionID` in C# and Go.

The history survives the run. When the dream reaches a terminal state (`completed`, `failed` or `canceled`), the pipeline's session is archived rather than deleted, which keeps its transcript available.